**`mock.clock(on)` in Claude Code mod tests**

`mock.clock(on)` returns a mock clock that answers every `$.clock` call a Claude Code mod makes during a test. `mock` is imported from the `claude-code/testing` module. The clock begins at `0` and stays put until the test moves it, which lets timer-driven code be checked without real waiting. A different starting time is passed in milliseconds.

```typescript
import { mock, test } from 'claude-code/testing'

test('starts at five seconds', async ($, on) => {
  const clock = mock.clock(on, { now: 5000 })
})
```